# How to Review AI Training Rights with the saas-msa-review Skill

The saas-msa-review skill, part of the commercial-legal plugin in Anthropic's claude-for-legal repository, calls AI/ML data rights the #1 emerging negotiation point in SaaS contracts. It directs Claude not to stop at checking whether an AI training clause exists. The review goes as follows.

**Work through all seven dimensions.** In order, they are explicit grant, implicit grant via policy, anonymization standard, competitive contamination, opt-out scope and durability, output ownership, and downstream regulatory chain.

**Start with the explicit grant.** Find out whether the vendor may use Customer Data, Customer Content or Usage Data for AI training, model improvement or ML development. On the purchasing side (the customer), the skill says the answer is usually no: training on customer data means the customer subsidizes the vendor's product and possibly leaks competitive information. On the sales side (the vendor), the right is revenue if obtained and a reputation risk if abused.

**Look for a grant hidden in policy.** A contract that incorporates the vendor's privacy policy or terms of service by reference may let the vendor add training rights unilaterally. The skill describes "The parties agree to the Provider's Privacy Policy as updated from time to time" as a training-rights grant waiting to happen. Watch also for "service improvement" or "analytics" catch-alls, and for "usage data" definitions that move logs and telemetry outside Customer Data so data-use restrictions don't apply.

**Match each dimension to the playbook.** The team's practice profile should hold a position for each under `## AI/ML training rights`.

**Report silence.** An agreement that addresses none of the seven still produces a finding: request an explicit prohibition, or a defined carve-out tied to each of the seven dimensions.